`matter.md` is the narrative file in each matter's folder in the `litigation-legal` plugin, part of the anthropics/claude-for-legal GitHub repository. The `/matter-intake` command writes it at intake, and `/matter-close` later appends to it. People may also edit it directly to keep notes on the matter's evolving theory and posture.

```
matters/[matter-slug]/matter.md
```